**Q: I run a small online shop and do my own marketing in the evenings. If I hooked OpenRush up to Claude, what would I actually be able to do from a chat?**

The Claude marketplace listing for OpenRush names four kinds of work. Once OpenRush is connected to Claude, you can research keywords, analyze competitors, check live Google search results, and track your own search traffic and ad spend. Some of that work looks outward at what is ranking in search and who you are competing with, while the tracking covers your own numbers. For a shop owner, that could mean asking Claude which keywords to go after and then asking how search traffic and ad spend have been running.